**Q: I've been making presentations for years and I'm wary of handing them off. If I use Claude for PowerPoint, what does it take over and what stays with me?**

Claude for PowerPoint takes on the mechanical work: slide generation, formatting, layout and restructuring. The story that the presentation tells remains your focus, and you stay in control of the output. The add-in is meant to accelerate your work while leaving you in charge of the result. In practice, you might decide which argument a client deck needs to make, then have Claude generate the slides, format them and restructure the order to fit that argument.